A podcast transcript summarizer has been running on Claude Haiku 5.5 with up-front reasoning switched off. To compare results, the developer points the same Claude API request at Claude Mythos Preview and changes nothing else. The request still includes `thinking: {"type": "disabled"}`, and it comes back as a 400 `invalid_request_error`:

```text
"thinking.type.disabled" is not supported for this model. Thinking defaults to adaptive mode when not specified; use "thinking.type.enabled" with "budget_tokens" for extended thinking.
```

Claude Haiku 5.5 accepts `"disabled"` at `high` effort or lower, but Claude Mythos Preview always thinks and rejects it. For the comparison run, the developer should drop the `thinking` parameter from requests to Claude Mythos Preview and lower `output_config.effort`. Thinking then runs in adaptive mode, the default on that model when `thinking` isn't specified.